# G0-Codes Versus G8-/G9- Codes in the procedure-coding Skill

Anthropic's procedure-coding skill (in the `anthropics/healthcare` repository) assigns two kinds of code. CPT codes, five digits or four digits plus F for Category II tracking codes, cover physician services, procedures and quality measures. HCPCS Level II codes, a letter followed by four digits, cover the supplies, devices and non-physician services outside CPT. Two groups of Level II codes begin with G, and the skill handles them differently.

| | G0-codes | G8-/G9- range |
|---|---|---|
| What they represent | Medicare preventive and screening services | Participation in a quality-reporting program |
| Related note content | Annual wellness visit, advance-care-planning, depression or alcohol screening, diabetes prevention | BMI in vitals, medication list reviewed, tobacco status in social history |
| Instruction to Claude | Code only when the note documents that the specific service was performed at this visit | Do not output |

For G0-codes, the clinical note settles the question. If it documents an alcohol screening performed at the current visit, the service can be coded; if alcohol appears only as a topic in the patient's history, it cannot.

The quality-reporting codes are excluded for a different reason. According to the skill, whether they belong on a claim depends on the practice's program enrollment and on the payer, and the clinical documentation does not decide either. A recorded BMI or a reviewed medication list is therefore not by itself grounds to report the corresponding quality code. Non-covered-item codes, which report a coverage determination, fall under the same ban.